Scheduled tasks, which run work automatically on a recurring basis or on demand, are available on all paid Claude plans: Pro, Max, Ultra, Team, and Enterprise. They work in Claude Cowork and also in the new Claude experience, which combines chat and Cowork. For Team and Enterprise organizations there is one more condition, because admins control access to Cowork through the admin toggle.